Without a Parallel account, a Claude user can still use four features of the Parallel Search plugin, within usage limits: Search, Fetch, Decisions and fast image search. Signing in is necessary for the other three named features, which are Research, advanced image search and monitoring. Which tools actually appear also depends on the account and the client, according to the plugin's marketplace listing.